To report that it could not do what the Claude desktop app asked, a connected Bluetooth LE device replies with `ok:false`, optionally adding `error:"..."`. Success uses the same shape, `{ "ack": "<same as cmd>", "ok": true, "n": 0 }`, in which `n` serves as a generic counter that holds something like bytes written for chunk acks and stays 0 otherwise. Every desktop message with a `cmd` field expects one of these matching replies, which the Hardware Buddy BLE Protocol calls acks.